A request with no thinking active can still have its token use adjusted on Claude Platform. The reason is that the relevant control is not tied to thinking alone: it also acts on written explanations and on the tool calls and function arguments Claude produces. Turn it down, and tool calls become both less numerous and terser. When thinking is active, those tokens are affected too. The control with this across-the-board scope is the effort parameter, set through `output_config.effort` in the Messages API.